**Forwarding and command settings in Claude Desktop SSH sessions**

`ForwardAgent`, `ForwardX11`, `Tunnel`, `LocalForward`, `RemoteForward` and `DynamicForward` stay off on the connection that carries a Claude Desktop SSH remote session. The command settings `RemoteCommand` and `LocalCommand` stay off as well. This holds whatever the host's entry in `~/.ssh/config` says, and it holds for both the device's OpenSSH client and the built-in SSH client. A separate `ssh` started for the session's terminal follows the same rule only in Claude Desktop 4.16336.0 or later.